Claude is not an image-generation tool. It does not generate photos or illustrations the way such tools do, so a request for a photograph of a landscape or a drawn book illustration falls outside what it produces. Its abilities with visual material are of two other kinds. Claude can build diagrams, charts, and interactive visuals in the conversation, a feature in beta on Claude web and desktop, and it can view and analyze images that a user uploads.